**Decision guide: which URL and credentials for the token usage report?**

The beta endpoint Get Token Usage By Dimension (`GET /v1/organizations/analytics/usage`) can be called through the Claude API, Claude Platform on AWS, or Google Cloud (Anthropic managed). It is not available to organizations with HIPAA readiness enabled. The platform decides the URL and the authentication.

**The same everywhere.** The example requests for all three platforms send `anthropic-version: 2026-10-21` and `anthropic-beta: analytics-usage-cost-2026-08-24`.

**If you use the Claude API,** call `https://api.anthropic.com/v1/organizations/analytics/usage` with `Authorization: Bearer $ANTHROPIC_API_KEY`. The key needs the `read:analytics` scope or must be an Admin API key.

**If you use Claude Platform on AWS,** the host includes your region: `https://aws-external-anthropic.$AWS_REGION.api.aws/v1/organizations/analytics/usage`. AWS SigV4 request signing takes the place of a Bearer key:

```bash
--aws-sigv4 "aws:amz:$AWS_REGION:aws-external-anthropic" \
--user "$AWS_ACCESS_KEY_ID:$AWS_SECRET_ACCESS_KEY" \
-H "x-amz-security-token: $AWS_SESSION_TOKEN" \
-H "anthropic-workspace-id: $ANTHROPIC_AWS_WORKSPACE_ID"
```

The last line is particular to AWS. The `anthropic-workspace-id` header appears in the AWS example request, and neither the Claude API example nor the Google Cloud example sends it.

**If you use Google Cloud (Anthropic managed),** the endpoint path follows a prefix that names your project:

```
https://claude.googleapis.com/v1/projects/$ANTHROPIC_GOOGLE_CLOUD_PROJECT/locations/global/claudeOrganization/invoke/v1/organizations/analytics/usage
```

Authentication is again a Bearer header, but the token comes from `gcloud` rather than from an Anthropic key: `Authorization: Bearer $(gcloud auth application-default print-access-token)`.